`fork_session` is an option in the Claude Agent SDK for Python that applies when resuming a session. Resuming with it branches the conversation, which lets a developer explore different approaches from the same starting point. The option was added in version 0.1.0, the release that renamed the Claude Code SDK to the Claude Agent SDK, under the feature name session forking.